**`claude attach` and `claude logs` with partial names (Claude Code v2.1.290)**

`claude attach` and `claude logs` are Claude Code shell commands that target a session, and v2.1.290 let them accept part of the session's name in place of its ID. Names are shown on each row of agent view, the research-preview screen for background sessions. For a session whose name contains "flaky", either of these works on v2.1.290 or later:

```bash
claude attach flaky
claude logs flaky
```